**Overnight job ran out of budget halfway through. Is the work lost, or is there some resume endpoint I should call?**

The work is preserved, and an ordinary session update continues it. A Claude Managed Agents session (beta) that reaches its budget goes idle with the stop reason `budget_reached`, keeping its history and sandbox. Update the session in one of two ways: set a new `max_list_cost` (the cap, in cents) above the consumed list cost, or remove the budget. Removal is one-way, since that session can't be given a budget again.

Once the update is accepted, the work that the budget paused resumes automatically, with no further client action. Workflow runs that a `user.interrupt` paused are the exception. They stay paused until you send a `user.message` asking the agent to continue its runs.